**What exactly does Claude Code do on its way out when a `claude -p` process gets SIGTERM? I have hooks and long Bash commands to think about.**

First it terminates the process tree of any Bash command that is still running, and records that command as killed in the session. Next it runs your `SessionEnd` hooks, then exits with code 143.

During that shutdown Claude Code starts no new tool call and sends no new request to the model. `SessionEnd` is the only hook that runs, so don't count on any other hook type firing after the signal arrives. The turn that was in progress is left unfinished with no recorded result.